**I'm adding a "grant more budget" button to our internal Claude Enterprise admin tool. There seem to be two ways to raise a cap. How should the button pick?**

Base the choice on whether the member has a pending increase request, meaning an open ask for a higher limit. If so, call `POST /v1/organizations/spend_limit_increase_requests/{id}/approve`. That single Spend Limits API call resolves the request and writes the member's per-user override. `POST /v1/organizations/spend_limits` would write the override too, but the request would remain pending, so keep it for members with nothing open.

The approval in the Python SDK's beta namespace looks like this, with `amount` as a string in minor units such as cents:

```python
client = anthropic.Anthropic()

increase_request = client.beta.organization.spend_limits.increase_requests.approve(
    "slir_01AbCdEfGhIjKlMnOpQrSt", amount="75000"
)
print(increase_request.status)
```

Both routes require an Enterprise Admin API key with `write:spend_limits`.